How long can a team count on a legacy Fable model staying in service? For the one released on September 1, 2026, retirement will come no sooner than September 1, 2027. That date is a lower bound, so the actual retirement could fall on it or later. Meanwhile the model can still be called, and its lifecycle status reads "Active (legacy)". These dates and this status belong to Claude Fable 5.1, the predecessor of Claude Fable 5.2.